A web app built with the Zoom Apps SDK (`@zoom/appssdk`) can find out both the meeting ID and the place in Zoom where it has been opened. The ID comes from awaiting `zoomSdk.getMeetingContext()` after `config()` has run and reading `meetingID`:

```javascript
const context = await zoomSdk.getMeetingContext();
console.log('Meeting ID:', context.meetingID);
```

The location arrives earlier, in the object that `zoomSdk.config()` returns. Values such as `'inMeeting'`, `'inMainClient'`, `'inWebinar'` and `'inImmersive'` appear there, as the Zoom plugin's `zoom-apps-sdk` skill shows, in the field named `runningContext`.